A Messages API request that sets the thinking type to `between_tools` is rejected by Claude Opus 5.6, so code arriving from Claude Sonnet 5.5 must drop that value. The same migration calls for two further checks. Requests that leave effort at its default get a lower level than on Claude Sonnet 5.5, and a data retention requirement applies to Claude Opus 5.6.